# Design note: measuring adoption of Claude at a nonprofit

**Goal.** An administrator of Claude for nonprofits needs a way to tell whether adoption is growing. Measurement runs through the first three rollout phases and relies on two instruments: the usage analytics dashboard and staff surveys. Usage analytics can be viewed on Team and Enterprise plans.

**Foundation (technical setup and access).** Success metrics are defined here, using the dashboard and surveys. The change management strategy is planned in the same phase and carries its own success criteria.

**Activation (first users and early wins).** Baseline surveys go out to track progress and use cases. Qualitative evidence comes from two places: Slack or Teams channels launched for ongoing discussion, and 30-day retrospectives that capture what the team learned.

**Acceleration (scaling and integration).** Admins track activity metrics in the dashboard and through further surveys. Three leading indicators, the early signals of adoption, are monitored:

| Leading indicator | Expressed as |
|---|---|
| Weekly active users | Percentage |
| Users with 10+ chats | Percentage |
| Project adoption | Percentage |

**Work that runs alongside the numbers.** During Acceleration, admins also build a schedule of weekly use case spotlights, share success stories inside the organization on a regular basis, and turn on the appropriate connectors and capabilities in admin settings.